A dive shop's Ruby tool asks Claude to write trip briefings and collects the prose with `message.content.select { |block| block.type == "text" }`. The request succeeds, yet the selection always comes back empty and the briefing sheet is blank.

The comparison is the problem. In the Anthropic Ruby SDK (the `anthropic` gem), each content block in `message.content` reports its kind through `.type`, and that value is a Ruby Symbol such as `:text` or `:thinking`. A Symbol is never equal to a String, so a test against `"text"` fails for every block, including the ones that do hold text. Comparing with `:text` fixes it:

```ruby
message = client.messages.create(
  model: :"claude-opus-5-6",
  max_tokens: 16000,
  messages: [{ role: "user", content: "Write a briefing for a shallow reef dive." }]
)

message.content.each do |block|
  puts block.text if block.type == :text
end
```

Any branch that looks for reasoning blocks follows the same rule and tests for `:thinking`.